**We run a public trip-planning site with Claude working behind the scenes on AWS. My team writes every prompt, so in Anthropic's portal that's internal, correct?**

No, that's **Customer use**. When the Verification Portal asks what a linked AWS account or Google Cloud project is for, the test is whether people outside your business use the product or service. Who writes the prompts doesn't decide it: the label applies even when end users have no way to prompt the model. Price doesn't decide it either, so a site that charges nothing is still **Customer use**. **Internal use** is for assistants, coding help, or data analysis for you or your team. Keep in mind that changing your answer afterward takes a request to Anthropic support.